# Self-test: predict what the Claude Platform on AWS client does

Each problem concerns the Python `AnthropicAWS` client (beta) for Claude Platform on AWS. SigV4 means AWS Signature Version 4 request signing.

**1. The shell exports `ANTHROPIC_AWS_API_KEY`, and the code passes `aws_profile`. Which is used?**
The profile, with SigV4. The ranking is `api_key` (bearer header), then `aws_access_key` plus `aws_secret_key` (SigV4), then `aws_profile` (SigV4), then `ANTHROPIC_AWS_API_KEY` (bearer header), then the default AWS credential provider chain (SigV4).

**2. The same variable is exported, no credential arguments are passed, and the default chain has valid AWS credentials. Are requests signed with SigV4?**
No. `ANTHROPIC_AWS_API_KEY` ranks above the default chain, so the key goes out as `Authorization: Bearer`.

**3. No region is configured anywhere, and the client uses SigV4. Which region does it fall back to?**
None. There is no default, and the client fails with an error because signing and the base URL both require a region.

**4. No region again, but the client has an API key and `ANTHROPIC_AWS_BASE_URL` is set. Does it fail?**
No. That combination doesn't need a region.

**5. A short-term API key, a token generated from AWS credentials, is requested for 8 hours using credentials that expire in 1 hour. What is the cap on its lifetime?**
One hour. The cap is the lesser of the requested duration, the credentials' expiry, and 12 hours; the default is 12 hours. After expiry you generate another token and build a new client, since the SDK won't refresh it.

**6. A script mints a short-term key and immediately uses it itself. Is that the usual choice?**
Usually not. A process able to generate the token already holds SigV4 credentials, and SigV4 is usually simpler. Short-term keys are for an API-calling process that is separate from the one holding AWS credentials.